**Inside my Claude tool runner loop I trigger the tools myself. Which check belongs in front of that?**

Confirm that the stop reason is `tool_use`. The beta tool runner in Claude's Python and TypeScript SDKs offers `generate_tool_call_response()` (TypeScript: `generateToolResponse()`), and that method runs the turn's tool calls. It does so even when the turn ended with `schema_enforcement_failed`, the stop reason that models later than Claude 5.5 can return in the rare case that output doesn't match your schema. Guard the call, as in this Python loop:

```python
for message in runner:
    if message.stop_reason != "tool_use":
        continue
    tool_response = runner.generate_tool_call_response()
```

Apply the same test if you skip the helper and execute a tool call directly in your own code.